**Does having `role: "system"` messages change how I strip thinking blocks?**

*A coworker says to delete from the rejected block onward when Claude Mythos 5.2 returns the "bound to a different conversation" 400. My transcripts include system-role messages, though.*

Your coworker's rule is the general one, and your transcripts are the exception. Normally you clear the Claude API's history-editing 400 by removing the thinking block that the error names plus every thinking block after it, then retrying once. When the history holds `role: "system"` messages, or has two messages with the same role in a row, you must remove every thinking block, including the ones before the named block.

After the retry, find the code that changed the system prompt, tools or earlier messages and stop it from editing history.